`agents.create()` makes a new persisted agent config in Claude Managed Agents (beta). Called on every invocation of an application, it carries two costs. Orphaned agents accumulate, and each run pays the latency of the create call for no benefit. The call is meant to run once, with the returned ID stored and reused by later `sessions.create()` calls.